**Question:** I checked the Usage tab for my plugin in Claude's developer portal, hoping to see which of my MCP tools get called most. It isn't broken down that way. Am I looking in the wrong place?

**Answer:** Yes, a plugin's **Usage** tab doesn't break usage out by tool. That view is in the connector's dashboard, which shows the server's health and its usage by tool. Your organization gets the dashboard by submitting the remote MCP server to Anthropic's directory as an MCP connector, a submission separate from the plugin bundle. The same submission gives you the connector's listing, where you edit its details and its authentication configuration. To submit, open claude.ai/directory/manage, select **Submit new**, and choose **MCP connector**.